"What does an AI system need before it can do more than chat?" A graduate student writing about enterprise AI wanted a practitioner's answer to that question.

Yusuke Kaji, General Manager of AI for Business at Rakuten, gave one in a Q&A with Anthropic about Claude Managed Agents. Rakuten had a strong early hunch that agents would need three persistent things to move past chat-based interaction: compute, memory and storage. Kaji said this "turned out to be exactly the right bet." Acting on it, Rakuten's engineers put significant effort into building from scratch the infrastructure that made its agents reliable and scalable. Kaji defended that expense as the right call at the time, since no one else had done it before and frontier problems often have no prior art.